A Compliance API response coded `transcript_read_server_busy` arrives with HTTP status 429 and the type `rate_limit_error`, the same pair that real rate-limit responses use. The code appears in `error.details.error_code` and marks the error called "Server busy reading large transcripts". It reports that too many large session transcripts are being read at once. It does not mean that your organization exceeded the shared limit of 600 requests per minute for each parent organization, or any other request budget. Only the messages endpoint for local sessions, which run on users' machines, returns it.